The `verify` skill for the computer-use-demo in Anthropic's claude-quickstarts repository gives two build times for the demo's Docker image. A cold build takes several minutes, which the skill attributes to apt, LibreOffice and a pyenv Python compile. A rebuild after changes that touch only source files finishes in seconds, since the layer for `requirements.txt` is cached separately. The build command is `docker build . -t computer-use-demo:verify`.